**Clearing out plugins nobody asked for**

After a month of trying out Claude Code plugins, Sam, a game developer, finds entries he never chose. They had been installed automatically because other plugins depended on them, and they stayed behind when he removed those plugins. He has been guessing which ones are safe to delete.

Claude Code 2.1.121 (April 28, 2026) added a command for these leftovers. `claude plugin prune` removes orphaned auto-installed plugin dependencies, meaning ones that came in automatically and are no longer needed by another plugin:

```bash
claude plugin prune
```

For future removals, the same release provided `plugin uninstall --prune`, which cascades, so the cleanup happens as part of the uninstall. Sam runs the prune command once for the existing clutter and adds `--prune` whenever he uninstalls a plugin.